**Tool call failed during the test, so I tore down the new project. It's late, and I'd like to fix the config tomorrow. OK? This is the no-gap Docker Compose change on a Claude Enterprise MCP tunnel.**

Fix it now. Recovery from a failed check in steps 2–4 (new proxy, new tunnel client, tool-call test) has two parts, and you've done one.

First, remove the new project before any retry, with `NEW` holding its name:

```bash
docker compose -p "${NEW:?}" down
```

Second, undo or correct the edit immediately. Both Compose projects run from the same directory, and the first project loads the same files when it restarts. A bad edit left in `config/` overnight would be picked up by the project that's still serving if it restarts.